**My understanding is that the CNA connector for Claude isn't text-only and can search pictures and video too. Can someone confirm?**

That's correct. The 中央社新聞 CNA TAIWAN NEWS connector in the Claude marketplace lists four tools for photo and video search: `cna-photo-search`, `cna-video-news-search`, `cna-newscast-search` and `cna-video-footage-search`. On the photo side, the listing says the data includes more than three million news photos, but it gives no comparable count for video. Like the rest of the connector, which lets Claude query the database of Taiwan's CNA (中央社), these tools need an active account with a registered subscription plan.